**How to follow Anthropic's three-step approach to AI adoption in life sciences**

Anthropic's Enterprise AI Transformation Guide for Life Sciences sets out a sequence for bringing AI into a life sciences organization. Anthropic describes the approach as proven, says it was developed alongside customers, and says it was built for the realities of regulated science.

1. **Lay the foundation.** Begin by building a solid base. Anthropic lists three parts of that base: strategy, stakeholder alignment, and governance. This work comes before any pilot.

2. **Launch a pilot.** Next, have teams run carefully chosen pilots. A pilot in this approach does two jobs at once: it shows value quickly, and it builds real expertise.

3. **Scale impact.** Finally, expand the pilots that succeeded across the business. The two means that Anthropic names for this expansion are structured rollout programs and centers of excellence.

The guide says it covers what matters at each step, and it starts with two practical tasks. One is identifying high-impact use cases, for which it looks across four areas: R&D, clinical development, regulatory affairs, and commercial functions. The other, which comes after it, is building business cases. Such a case has to win cross-functional support while also meeting compliance requirements.

Order is explicit in Anthropic's description: organizations "begin" with the foundation, run pilots "next," and "finally" expand the successful ones.